The largest word range, 1,000-1,400, goes to Management Team, and the smallest, 500-700, applies to both Customers & Go-to-Market and Market Opportunity. Between those sit three other ranges: 800-1,200 words apiece for Company Overview, Company History and Industry Overview; 700-1,000 words apiece for Products & Services and Competitive Landscape; and 600-900 words for Risk Assessment. These are the per-section length targets written into the output template for Task 1 (Company Research) of the initiating-coverage skill, which Anthropic publishes under equity research in its `anthropics/financial-services` GitHub repository.